One way to improve a Claude moderation filter is to have the model reason through a post in steps before it gives a verdict such as ALLOW or BLOCK. The change is made in the prompt, which explicitly tells Claude to work through clear steps within `<thinking>` tags. The technique is called chain-of-thought prompting, or CoT, and the March 3, 2024 Claude Cookbook recipe "Building a moderation filter with Claude" applies it to a filter running on `claude-haiku-5-5`.